**A killed container leaves no record of its last moments**

A platform engineer named Tomasz runs Claude Agent SDK jobs in containers that his orchestrator terminates when they overrun. The runs he most wants to investigate are the terminated ones, and their OpenTelemetry data stops well before the kill.

The Claude Code CLI, which the Agent SDK launches as a child process, holds telemetry in a batch buffer between exports. If the process is killed before the CLI shuts down, everything still in that buffer is lost. A second, separate gap exists on a clean exit, where the final flush is limited by a short timeout. Lower export intervals reduce both windows, though they do not remove them.

Because the child process inherits the application's environment by default, Tomasz can set the values in his Kubernetes manifest beside the exporter variables:

```
OTEL_METRIC_EXPORT_INTERVAL=1000
OTEL_LOGS_EXPORT_INTERVAL=1000
OTEL_TRACES_EXPORT_INTERVAL=1000
```